The Aikido Security plugin for Claude Code does not require the `/aikido:scan` command to start a check. Users can also ask Claude in ordinary language. Two example requests are "scan my code for security vulnerabilities" and "check for exposed secrets in the files I changed."